The federation environment variables are the wrong way to configure Workload Identity Federation for the Anthropic Terraform provider on GitHub Actions: with them, `terraform apply` fails. The command makes two connections to the Claude API, one for the plan and one for the apply. A GitHub Actions identity token is, by default, accepted only one time. A federation profile solves this because it saves the access token, which the second connection then uses.